**Going back to 0.15.0: is everything called `onprem` again?**

*We may roll self-hosted Claude Managed Agents on Docker Compose back to 0.15.0. I remember the old `cma-onprem` naming, so do I switch both the service and the admin command?*

Only the service. A rollback uses the names of the release that you're returning to, and the two names have different cutoffs:

| Current name | Earlier name | Use the earlier name on |
| --- | --- | --- |
| `cma-server` (Compose service) | `cma-onprem` | 0.15.0 or earlier |
| `cma-server-admin` (command) | `cma-onprem-admin` | 0.14.0 or earlier |

For 0.15.0, pair the `cma-onprem` service with `cma-server-admin`. A rollback to 0.14.0 or earlier needs both earlier names.